New hires at Ingrid's agency keep asking what the team's Claude Code plugin, `deploy-tools`, is for. She wants them to type one short slash command and get the answer, and she wants to choose the command's name herself.

The `commands` field in `plugin.json` accepts three shapes: a path, an array of paths, or an object map. A path names either a flat `.md` command file or a directory. The object map suits Ingrid, because each key becomes the command name after the plugin prefix.

```json
{
  "name": "deploy-tools",
  "commands": {
    "about": { "content": "Explain what this plugin provides." }
  }
}
```

With this manifest, the key `"about"` runs as `/deploy-tools:about`. Setting `commands` replaces the default scan of the `commands/` directory, so she should also declare any existing commands that she wants to keep.